Building a list of batched Claude requests to send again starts with finding the ones that expired, since those need resubmitting. Expiry sits alongside three other outcomes in the Message Batches API: succeeded, errored and canceled. The Anthropic Java SDK exposes them on `result()` as `expired()`, `succeeded()`, `errored()` and `canceled()`, each tested with `ifPresent`. That `result()` and the identifying `customId()` belong to `MessageBatchIndividualResponse`.

```java
List<String> toResubmit = new ArrayList<>();
results.stream().forEach(response ->
    response.result().expired().ifPresent(expired ->
        toResubmit.add(response.customId())));
```

The `results` variable comes from `client.messages().batches().resultsStreaming(batch.id())`.